`workspace_id` is the field of a `BetaOrganizationTunnel` object that gives the ID of the Workspace an MCP tunnel belongs to, for example `wrkspc_01AbCdEfGhJkLmNpQrStUvWx`. It may be `null` for a tunnel in the default Workspace. The assignment is fixed, since a tunnel never moves to another Workspace. The Claude Admin API returns this object from Archive Tunnel, its deprecated beta endpoint for archiving tunnels.